**I'm new to open source. If I only edit an existing file or write some docs for k12-teacher-skills, does that count as a "Contribution" under the CLA?**

It does, provided it is original work that you intentionally submit. The Individual Contributor License Agreement (CLA) v2.2 for Anthropic's k12-teacher-skills project defines a "Contribution" as any original work of authorship, "including any modifications or additions to an existing work," that you intentionally submit to Anthropic, PBC. The submission must be for inclusion in, or documentation of, any of the products owned or managed by Anthropic, which the agreement calls the "Work." Edits to existing material are covered by the wording on modifications, and docs are covered by the wording on documentation.